**Q: There's an admin scope for changing a Zoom account's locked settings, so I figured `account:read:lock_settings:admin` would be listed for reading them. Is it?**

No, the read side is listed with a `:master` scope only. In the granular OAuth scopes reference of the partner-built Zoom plugin (part of Anthropic's knowledge-work-plugins repository), which records the permission strings for each Zoom API endpoint, "Get locked settings" shows just `account:read:lock_settings:master`. You are right about the update side: "Update locked settings" lists both `account:update:lock_settings:master` and `account:update:lock_settings:admin`. The two endpoints are asymmetric in that reference, with an `:admin` option for updating locked settings and none for getting them.